**Q: My understanding is that an MCP server's token gets saved on the agent. How else would Claude Managed Agents know which token goes with Slack?**

The token isn't part of the agent. An agent definition declares the MCP server's name and URL with no authentication, and the secret is stored as a credential in a vault. Each MCP OAuth credential names its server through `mcpServerUrl`, and a session gains access to it when you attach the vault. In the Anthropic Java SDK (beta namespace), the credential's auth begins like this:

```java
BetaManagedAgentsMcpOAuthCreateParams.builder()
    .mcpServerUrl("https://mcp.slack.com/mcp")
    .accessToken("xoxp-...")
```

That URL marks the credential as belonging to the Slack MCP server. Then add `.addVaultId(vault.id())` to `SessionCreateParams.builder()` when you call `client.beta().sessions().create(...)`.